**How many database connections will Claude apps gateway open on Cloud Run? Trying to decide whether the instance cap of 8 is safe for us.**

Every gateway instance can hold up to `store.max_connections` Postgres connections, and that `gateway.yaml` setting defaults to five. The Google Cloud worked example deploys with `--max-instances=8`, so at the default those eight instances could hold 40 connections between them.

That isn't the whole count, though. A rolling update starts extra instances, and those need to be included as well. Compare the total against the connections your database has left for the gateway, and use that check to decide whether 8 suits your database. The value comes from a worked example, not a supported production deployment.